Wen, a freelance translator on a Max plan, set up a Claude Cowork project from a folder on her computer some time ago. She would like it tied to her account and wonders whether she has to rebuild it.

She doesn't. Claude Desktop automatically moves projects created from a folder on the computer into the user's Claude account, and each project keeps its name. After the move, the original local project no longer appears in the projects list, so Wen should look for the same name as a project in her account.

Timing depends on the plan. On Pro, Max, and Ultra plans, the move happens in Claude Desktop. On Team and Enterprise plans, it happens once Chat and Cowork unified is on for the user. The project's folders and files stay on the computer.